A freelancer built a Claude Code plugin that replaces long conversations with her own condensed version. On a client's managed machine it never fires, and she wants to know what she can still do.

The client's machine seats the sec-default mod, which continues `session.compact` whole past the user tier, the tier of plugins a person installs. Her own compaction hook does not run there, and a conversation that a person's plugin answers in place of a compaction is never installed. What a compaction leaves behind is thus made by the engine or by the organization, and its summary is stored as made. One option remains open to her: the plugin may still ask for a compaction, and the engine then makes it.